A golf resort is connecting its tee-time server to Claude, and the developer has blocked out an afternoon to request a fresh TLS certificate for the new hostname. That afternoon may be unnecessary.

Each route added to a Claude Enterprise MCP (Model Context Protocol) tunnel, meaning each name mapped to an internal server, brings a new hostname that the proxy's server certificate must cover. What to do depends on the kind of certificate installed:

- **Wildcard:** it already covers the hostname, so nothing changes. The certificate from the tunnel's setup component is a wildcard.
- **Any other kind:** renew the server certificate with one that also covers the new route's hostname.

The resort's tunnel still uses the setup component's certificate, so the developer moves straight on to mapping `tee-times` to the server. If the stack ran on several clusters or hosts, the check would be repeated on each.